**How do I keep the common case of an Agent Skill short while still covering a rarer, more involved case?**

Put a quick start with inline code in the `SKILL.md` body, and hand off the specialized case to a bundled file through a regular Markdown link. A custom PDF Skill might do it with a Python snippet that uses `pdfplumber`:

````markdown
# PDF Processing

## Quick start

Use pdfplumber to extract text from PDFs:

```python
import pdfplumber

with pdfplumber.open("document.pdf") as pdf:
    text = pdf.pages[0].extract_text()
```

For advanced form filling, see [FORMS.md](FORMS.md).
````

Text extraction, the everyday task, is answered right there in the instructions that Claude reads when the Skill triggers. The last line tells Claude where the form-filling guidance lives, and Claude opens `FORMS.md` with bash if the task involves forms.